Citations is a Claude Platform feature for answers that are based on your documents. When it is used, Claude's response cites the exact passages that support each of its claims. The citation works at the level of the individual claim and the specific passage, so a reader can see which part of a document stands behind which statement.